Confirming that a Claude Skills request really produced a file means inspecting the download results. The Claude Cookbook's financial applications notebook (October 15, 2025, Python) reports success only when the results are non-empty and their first entry has `"success"` set. Those results come from `create_skills_message`, the notebook's helper that sends the beta request and downloads the files. Just before the check, it displays them with `print_download_summary`, a utility from the cookbook's `file_utils` module.

```python
excel_response, excel_results = create_skills_message(
    client,
    financial_dashboard_prompt,
    [{"type": "anthropic", "skill_id": "xlsx", "version": "latest"}],
    prefix="financial_dashboard_",
)
print_download_summary(excel_results)
if len(excel_results) > 0 and excel_results[0]["success"]:
    print("\n✅ Financial dashboard Excel created successfully!")
```